An operator who copies a documented command for self-hosted Claude Managed Agents may find that it names a Kubernetes object differently from their cluster. This happens when the first install was release 0.15.0 or earlier, which called things `cma-onprem` where later releases say `cma-server`, and the old object names were preserved. Upgrading doesn't rename those objects, so the command has to be edited to use the older names. The server values file setting that preserves them is `earlierNames: true`.